A game studio drives its interactive story characters with Claude Sonnet 5.5. A programmer writing the request configuration from memory wants to choose what happens when replayed reasoning no longer matches the edited story history, and he cannot recall the setting's name or options.

This is preserved thinking, where each `thinking` block is tied to the `system` prompt, `tools` and messages before it. The setting is `prefix_mismatch_behavior`, written with exactly that name and nested under `thinking.block_binding`. It takes one of two values. `"error"` fails the request, and `"drop_block"` loses the reasoning after the edit point.

```json
"thinking": {"type": "adaptive", "block_binding": {"prefix_mismatch_behavior": "error"}}
```

```json
"thinking": {"type": "adaptive", "block_binding": {"prefix_mismatch_behavior": "drop_block"}}
```

The field is in beta, so either form requires the header `anthropic-beta: thinking-binding-controls-2026-08-01` on the Messages API request.